**A second approval brought no second email**

A customer who is already linked and approves the same app once more hears nothing from Anthropic. An approval that the developer's back end never follows up on is equally quiet. The linking message, which like unlinking messages points to the customer's Linked platforms page, goes out when approval is followed by one back-end step, and even then delivery isn't guaranteed. In Claude Platform's Linked billing beta, that step is the code exchange.